The library publishing setting in claude.ai admin settings, which owners set to Open, Requires review, or Off, applies to more than the first release of a skill or plugin. Anthropic's changelog states that new versions of a skill or plugin already published to the organization's library in Claude go through the same setting.